A new hire at a comic-book inventory startup follows a setup note, types `console.anthropic.com` and lands on `platform.claude.com`. Unsure whether she has reached the right site, she messages the team before signing in.

She is in the right place. On January 12, 2026, the Claude Console moved to `platform.claude.com`, its new home under the Claude brand consolidation. Starting that day, `console.anthropic.com` redirected there automatically.

```
old address: console.anthropic.com
new address: platform.claude.com
```

Anthropic stated that existing bookmarks and links would continue working through the redirect, so the old setup note still gets people to the Claude Console. The team can edit the note to show the new address so that the next hire is not surprised by the changed domain.